A QA engineer at a game studio copied a sample in which Claude Opus 5.6 clicks through a desktop application, and he wants to point it at the studio's level editor. The studio buys its Claude access through Amazon Bedrock, so he needs to know whether the sample's model carries over.

It doesn't. The sample relies on the browser and computer use SDK toolsets, Python and TypeScript classes that connect Claude to a browser or desktop through a driver the developer supplies. On Amazon Bedrock they are in beta through the Messages API for Claude Fable 5.1, Mythos 5.1, Fable 5, Mythos 5, Opus 5.5, Opus 5, Opus 4.8, Sonnet 5.5, Sonnet 5, and Haiku 5.5.

Four models supported on the Claude API are missing from Bedrock's list: Claude Fable 5.2, Mythos 5.2, Opus 5.6, and Sonnet 5.6. The engineer picks Claude Opus 5.5, which Bedrock does list for these toolsets.